**Which requests need the compaction header?**

After an agent's older messages are swapped for a summary, every following Claude API request carries the compaction block that contains the summary. Since server-side compaction is a beta feature, enabling it once on the summary request isn't enough: all the requests that come after must enable it too. The header to send each time is `compact-2026-09-04`. With the Python SDK, keep this argument on the summary call and on the later `client.beta.messages.create` calls:

```python
betas=["compact-2026-09-04"]
```